**How to return a workspace to its organization's limits after a load test**

Temporary overrides, the rate limit values stored for one workspace, are removed by sending `null` to the Set Workspace Rate Limits endpoint of Claude Platform's Rate Limits API. Admin API credentials are required, and the endpoint isn't available on Claude Platform on AWS.

First preview what the workspace will fall back to. Inherited values are visible in two places: the organization endpoint, or the workspace list endpoint called with `include_inherited=true`.

Next, plan one request per rate limit group. Identify each group by `rate_limit_id`, the top-level `id` of its entry in the organization endpoint's response. The `rlg_` identifier inside `group` isn't the one to send.

In the Python SDK, `None` clears a limiter type:

```python
client = anthropic.Anthropic()

entry = client.organization.workspaces.rate_limits.update(
    "rlt_016qriyigbdebqkzhMujdHkX",
    workspace_id="wrkspc_01JwQvzr7rXLA5AGx3HKfFUJ",
    limits=[
        {"type": "requests_per_minute", "value": None},
        {"type": "input_tokens_per_minute", "value": None},
    ],
)
```

Clearing has fewer restrictions than setting. A `web_search` group lets you set only `tool_uses_per_second`, yet any settable limiter type can be cleared on any `model_group`, `web_search`, or `batch` group.

If the call errors after passing validation, the first override may be gone while the second remains, because entries are applied in turn and earlier ones stay applied. Send the identical request again, since each entry is absolute. Check with colleagues first: if one of them set a new `requests_per_minute` value in the meantime, your resend clears it.

Expect the old caps to keep applying until the change takes effect, within about an hour.